An electronics shop owner adds a chat assistant, built with the Claude API, to her website. A customer types, "When does my 90-day warranty expire?" and gives no purchase date. Her developer is about to add a mandatory form in front of the chat to collect such details.

The assistant is an agent: Claude has a goal and tools, including `add_duration_to_datetime`, which adds time to a given date, and it decides how to use them. A Claude agent can recognize when it needs more information. Faced with the warranty question, Claude asks when the item was purchased before calculating the expiration date.

The exchange therefore runs in a sensible order. Claude asks for the purchase date, the customer supplies it, and only then does Claude work out when the 90 days end.